**Q: I want an audit script to run after every edit, org-wide. If I define the hook in the Claude apps gateway policy, do I install the script on the gateway server?**

Install it on the developers' machines. Org-wide `hooks` in a Claude apps gateway policy run their commands on each client, not on the gateway, so the command path must exist on every client OS the policy covers. This block, placed inside the policy's `cli` or `code` settings, runs a script after edits and writes:

```yaml
hooks:
  PostToolUse:
    - matcher: "Edit|Write"
      hooks:
        - { type: command, command: /usr/local/bin/audit-edit.sh }
```

Check that `/usr/local/bin/audit-edit.sh` is present on each operating system your matching users run. The Claude Code CLI also shows each developer a security approval dialog before applying delivered hooks.